# List-Change Notifications in MCP TypeScript SDK v2 Servers

An MCP (Model Context Protocol) server offers tools, resources and prompts to its clients, and that set can change while the server runs. Version 2 of the MCP TypeScript SDK, published as `@modelcontextprotocol/server`, announces such changes with `list_changed` notifications. The Node/TypeScript SDK v2 guide in the mcp-builder skill of Anthropic's anthropics/skills repository describes two ways to send them.

**Registration handles.** Each call to `registerTool`, `registerResource` or `registerPrompt` returns a handle. Changing that handle sends the `list_changed` notification that matches its kind. On a tool handle, `disable()`, `enable()`, `update()` and `remove()` each send `notifications/tools/list_changed`:

```typescript
const exportTool = server.registerTool(
  "example_export_data",
  { description: "Export workspace data (export-enabled plans only)" },
  async () => ({ content: [{ type: "text", text: "Export started" }] })
);
exportTool.disable(); // Sends notifications/tools/list_changed
exportTool.enable(); // So do enable(), update(), and remove()
```

**The HTTP handler.** `createMcpHandler(createServer)` builds the handler used for Streamable HTTP serving, and behind it every request gets a server instance of its own. For that reason changes are published through the handler and not through the registration handles. The calls are `handler.notify.toolsChanged()` and `handler.notify.resourcesChanged()`.

The guide attaches one rule to notifications: send them only when the server's capabilities actually change.

A related task, notifying subscribed clients when resources change, is demonstrated by the `subscriptions` example under `examples/` in the modelcontextprotocol/typescript-sdk repository. It is a runnable server and client pair, as are two neighboring examples. The `streaming` example covers progress reporting, log messages and cancellation in long-running tools, and the `elicitation` example shows a server asking the user for input in the middle of a call.